Amazon Bedrock and Amazon Bedrock (bedrock-runtime) both support OpenTelemetry tracing for the Messages API, on all Claude models. OpenTelemetry is a vendor-neutral standard that records a request as a trace and each of its steps as a span. The Messages API is the only API listed for tracing on these two platforms. Managed Agents does not appear as a supported API for OpenTelemetry tracing on either one.